A developer preparing to tag claude.ai projects through the Admin API needs a reporting category and a credential, and each comes from a particular role. The credential, an Enterprise Admin API key, comes from the primary owner, who makes it in claude.ai within the organization where the projects are held. The category, called a tag key, comes from an organization owner using the tags page (https://claude.ai/admin-settings/tags, under **Organization settings**). Both steps assume a Claude Enterprise organization with access to the project tags beta.